The grader for a houseplant-care advisor marks "water weekly" and "water every seven days" as different answers. Its developer fixes the bug in the middle of a tuning session, and the next eval round does not launch.

In the `/claude-api hillclimb` workflow, the grader is a harness file, like the runner script and anything else that the eval command executes, and these are listed in `_state.json.harness_paths`. The runner refuses to start when a listed file differs from the state that the user last accepted. To accept the new state, the developer reviews the edit and runs the runner with `--approve-harness`.

The flag exists so that an unreviewed edit to a listed file shows up as a stopped round. Without that stop, the loop would continue on a silently different eval. Only files that the gate digests are checked.